While setting up a glaze-recipe helper for a pottery supply shop, a developer types model names from memory. Having seen `claude-opus-4-6`, he shortens the 4.5 models the same way and drops everything after the version number.

The helper runs on Claude Managed Agents (beta), whose supported Claude 4-series models do not all share one ID pattern. Four are listed without a date:

- `claude-opus-4-8`
- `claude-opus-4-7`
- `claude-opus-4-6`
- `claude-sonnet-4-6`

The two 4.5 models are listed with a date suffix:

- `claude-opus-4-5-20251101`
- `claude-haiku-4-5-20251001`

To try Haiku 4.5 or Opus 4.5, he should copy the full dated ID, taking care that the dates differ: `20251001` for Haiku and `20251101` for Opus. These six are the whole 4-series list, which has one Sonnet model and one Haiku model.